**Receiving mid-turn warnings and notices from the stream**

Warnings and notices that come up while a turn runs used to be left out of stream-json output. That changed with release 0.3.283 of the Claude Agent SDK for TypeScript, which started passing them along in the stream. A host that wants to display or log them looks for messages of the kind `system/informational`.